**Worked example: drafting a summary under tres-report-analyzer**

Suppose that a user of the TRES Finance plugin for Claude Code uploads an XLSX report exported from TRES Finance, and the plugin's tres-report-analyzer skill has finished its analysis. In this hypothetical case the report shows a total value of $1,234,567.89 and no failed checks or other problems. The skill's instructions shape the draft in three ways.

**Order.** Findings are to appear by importance: (1) red flags, if any; (2) key metrics; (3) notable items; (4) action items, if any. With no red flags in this report, key metrics are the first findings that the user reads.

**Numbers.** The style rules tell Claude to use actual numbers from the data in place of vague descriptions, so a phrase such as "a sizable total" does not qualify. Large numbers are also to be rounded sensibly, and the skill's own illustration uses this figure: $1,234,567.89 becomes $1.23M.

**Punctuation.** Em-dashes and en-dashes are not allowed, and Claude writes -- instead. The metric could therefore read:

```text
Total value -- $1.23M
```

Notable items follow the metrics. Under that heading the skill places the largest transactions, the top holdings and the biggest movers. Action items come last among the findings and name specific things that the user should investigate or fix. Since the skill includes them only if any exist, a report with nothing to investigate or fix produces no action items.